**Which identifiers enable computer use with Claude Sonnet 5**

A developer building an agent that works from screen images and operates a computer needs Claude's computer use capability. With Claude Sonnet 5 on the Claude API, there are two supported routes to it. One is a tool version, named `computer_20251124`. The other is a toolset, named `computer_toolset_20260801`. An integration based on either identifier uses a form of computer use that Claude Sonnet 5 supports.